**How the Anthropic Java SDK represents data and errors**

A client library for the Claude API has to offer convenient types for the documented API while leaving room for parts that its types don't cover yet. Three choices in the Anthropic Java SDK shape how that works.

The first concerns individual fields. Each is held as a `JsonField<T>`, not a bare `T`. In JSON, a property can be left out or can be present with the value null, and `JsonField<T>` represents those two states separately. The same wrapper allows lazy validation of an API response against its expected shape, and it makes undocumented API functionality usable.

The second choice is a set of methods for untyped data. On the request side, `putAdditionalHeader` sets an extra header, `putAdditionalQueryParam` an extra query parameter, and `putAdditionalBodyProperty` an extra property in the body. On the response side, `_additionalProperties()` gives access to undocumented properties. These serve parts of the API that are undocumented or not yet supported by the SDK.

The third is the omission of two familiar patterns. Data classes are absent because adding a field to one is not backwards compatible, and the SDK avoids a breaking change for every added field. Checked exceptions are absent as well; Kotlin omitted them too. They are verbose to handle, they invite error handling in layers that can do nothing about the error, and the function coloring problem makes them tedious to propagate and awkward to combine with lambdas.